A consultant named Tobias is preparing a short demo for a client and wants no more than five skills to appear in his Terraform output. A complete listing would crowd the screen.

He can cap the result with `max_items`, an optional Number argument of the `anthropic_skills` data source in the Anthropic Terraform provider, which is in public beta. The data source lists skills, and `max_items` sets the maximum number of items it fetches:

```hcl
data "anthropic_skills" "demo" {
  max_items = 5
}
```

The value 0 needs care. It does not ask for an empty result: when `max_items` is 0, all items are fetched, exactly as when the argument is left unset. After the demo, Tobias can get the full list back either by deleting the line or by writing `max_items = 0`.